**Gaps in the running commentary a user sees**

Users watching an agent work may see nothing where a lengthy explanation between two tool calls was expected. On Claude Managed Agents (beta), this can happen with some models, Claude Opus 5.5 among them, and the remedy is in the prompt: ask for each update as one short sentence. The cause shows in the event stream, where a textless `agent.thinking` event takes the place of the `agent.message` that would have held the words.